When an Owner creates a setup token for a Claude Enterprise MCP tunnel and later creates a connect token, the Compliance API (if turned on) logs both events under one activity name, `tunnel_token_minted`. The same holds when the tokens are withdrawn. Revoking the setup token after setup and revoking an old connect token each appear as `tunnel_token_revoked`.